**Why does an MCP server connecting late break thinking on the Claude API?**

Because it changes the `tools` array after the first request. The Claude API's preserved-thinking prefix check confirms that the conversation before a replayed `thinking` block, tools included, is unchanged. Adding or removing a tool produces the break `tool_set_changed`, with kind `tools_changed`.

A late plugin or MCP server is one trigger. A provider disconnecting or a permission changing mid-session does the same thing. The `prefix_diff.py` script shows it as `tools: X added` or `removed`. In your code, look for `tools` being mutated after session start, or a tool listing fetched on every request. The simplest prevention is to declare the full tool set when the conversation starts.